**Less downscaling with similar precision: which model offers it?**

An agent on the beta `computer_20251124` computer use tool may want accurate clicks without shrinking its screenshots much. Among models on that tool, Claude Opus 4.6 trails Claude Sonnet 4.6 in mechanical click precision and in tolerance for heavily downscaled images. A third model narrows the gap from two sides: it clicks with precision roughly on par with Claude Sonnet 4.6, and its higher resolution limit cuts the amount of downscaling needed. That model is Claude Opus 4.7.